**Q: A colleague told me the WiX Stores Sales & CRO - Automations.app plugin might steer me toward Poptin in its advice. True?**

Your colleague is correct, and the plugin's listing in the Claude marketplace discloses it. The wording is: "Results may recommend a free signup for Poptin’s own service or mention its paid plans." That covers two possibilities, a suggestion to sign up for Poptin's service at no cost and a mention of the plans that Poptin charges for. The listing says "may", so it does not state that every result includes such a recommendation. The plugin itself audits a Wix Stores URL to find what is costing the store sales.